`category`, the singular grouping field in version 1 of the hillclimb state schema, was replaced in version 2 by `tags`, an optional `string[]` on `Example` (one eval row in `state.json`, the input to the claude-api skill's report renderer). The array is ordered. The report UI clusters rows by `tags[0]`, the primary grouping key, and any later entries work as secondary filters.

```json
"tags": ["geometry", "multi-step"]
```

Here the row clusters under `geometry`, and `multi-step` is a filter.